**knowledge-synthesis skill: rules on answer shape**

Among the summarization rules of the knowledge-synthesis skill, part of the enterprise-search plugin in Anthropic's knowledge-work-plugins repository, three govern how Claude shapes a reply. They read "Lead with the answer, not the search process", "Do not list raw results — synthesize them into narrative", and "Group related items from different sources together". Sources here are the connected company tools being searched, such as chat, email and cloud storage.